**Code review question: our Java service says `projectId`, the PHP one says `projectID`, and the C# one capitalizes everything. Is somebody wrong?**

All three are right, because each SDK spells the Analytics API project report fields its own way.

| Field | Java | PHP | C# and Go |
| --- | --- | --- | --- |
| `claude_project_id` | `claudeProjectId` | `claudeProjectID` | `ClaudeProjectID` |
| `project_id` | `projectId` | `projectID` | `ProjectID` |
| `project_name` | `projectName` | `projectName` | `ProjectName` |
| `time_bucket_width` | `timeBucketWidth` | `timeBucketWidth` | `TimeBucketWidth` |

Java and PHP part ways only on the two ID fields, where Java ends in `Id` and PHP ends in `ID`. C# and Go also write `amount`, `usage` and `cost` as `Amount`, `Usage` and `Cost`. Reports grouped by project or project tag are in beta and limited to Claude Enterprise organizations with access to project tags.